**Bounding the slowest tasks of a Claude agent: stops and signals**

An agent's latency on the Claude API is often described by percentiles: p50 is the median task time, p90 is the time that nine tasks in ten beat, and p99 covers the extreme tail. Levers such as token management, model choice, effort and thinking bring p50 and p90 down, yet none of them puts a bound on p99. The worst waits often come from erroneous trajectories: a call stalls, a reply runs on, or a loop keeps looking things up. An agent needs explicit limits on its longest tasks to contain these.

Such limits are of two kinds. A *stop* is enforced from outside the model, either by your code or by the API. A *signal* is a count that the model can see and pace itself to. Either kind can count tokens, calls or seconds.

| Limit | Kind | What it counts |
|---|---|---|
| `max_tokens` | Stop, by the API | Tokens |
| A task budget | Signal | Tokens |
| A turn cap | Stop, by your code | Calls |
| A last-call message | Signal | Calls |
| A timeout | Stop, by your code | Seconds |
| A clock shown to the model | Signal | Seconds |

Each kind has a gap when used by itself. A stop alone cuts the task off and leaves no answer. A signal alone does nothing when a call stalls. Used as a pair, they let the model see the limit approaching and answer before the stop has to act, while the stop remains in place for the cases that the signal cannot reach.